Oskar runs ticketed author talks on his bookshop's website. He would like the embedded meeting to stop showing its passcode and invite link, and he wants a few built-in buttons gone. His first idea is to hide them with style rules.

The Zoom Meeting SDK troubleshooting guide, found in the partner-built Zoom plugin in Anthropic's `knowledge-work-plugins` repository, recommends a different order for such requests on the web. First, confirm which of the two web views is in use, Client View or Component View. Next, prefer the customization options that are supported, for example `customize.meetingInfo` in Component View. Brittle CSS hacks are to be avoided unless there is no supported alternative.

For more detail the guide points to `web/references/component-view-ui-customization.md`. Oskar checks his view and looks for a supported option before he writes any CSS to override Zoom's interface.